**No second chance after the bucket is connected**

Planning to connect a customer's bucket first and name the customer afterward doesn't work on Claude Platform, because one setting is accepted only at connection time. A bucket connected without that setting can end up holding other customers' data, and the omission can't be repaired by adding the value later. The setting is the customer's user profile, so have it ready before you connect a customer-held Amazon S3 or Google Cloud Storage bucket for Enterprise Frontier Safeguards (EFS).